Harvest season has ended at a farming cooperative, and a Python job should strip the seasonal crew's special access rule from a company plugin in Claude. The URL for the operation lists the plugin first and the group second, so the developer is unsure how to order the arguments.

With the Anthropic Python SDK, the Plugins API call that removes an installation setting takes the target as its positional argument and `plugin_id` as a keyword argument:

```python
client = anthropic.Anthropic()

removed_setting = client.organization.plugins.installation_settings.remove(
    "rbac_group_01F3xQqQzXyWvUtSrQpOnMlK",
    plugin_id="plugin_01Hq3vX8kZcN2mB7pR4tY9wL",
)

print(f"plugin_id: {removed_setting.plugin_id}")
```

The target here is the crew's `rbac_group_` ID, and the literal `organization` would address the organization-wide setting. The method applies to organization-owned plugins, and a target with no setting of its own returns `404`. It requires an Enterprise Admin API key with the `write:plugins` scope, in a Claude Enterprise organization.